Suppose a click in your browser changes a page title, moves a tab to a new URL, makes another tab active, opens a tab or starts a download. With the browser use tool on the Claude API (`browser_toolset_20260801`), you report such changes by adding a `browser_state` block to that call's `tool_result`, listing every open tab rather than only the changed ones. If nothing changed and no `state_changes` entry (a record of a side effect) is due, the block can be left out. That freedom covers every member tool except `new_tab`, `switch_tab`, `close_tab` and `list_tabs`.